**Walkthrough: how Kai's platform handles security data**

Kai's AI-native security platform runs the entire exposure management cycle, with Claude as its analysis layer. The Kai case study on claude.com describes the following parts.

1. **Collection.** The platform autonomously pulls data from scanners, logs, asset inventories, and threat feeds.

2. **Preparation.** Raw security data passes through a harness before any of it reaches the model. The harness is a layer of deterministic algorithms at the core of the architecture, and it ingests, cleanses, deduplicates, validates, and chunks the data.

3. **Model analysis.** Claude then analyzes inconsistent findings and extracts insights from unstructured data. Kai routes this work across Claude Sonnet and Opus models, applying whichever best suits each task; the case study gives no version numbers.

4. **Correlation.** Multiple investigative agents correlate the collected data and separate true exposures from noise.

5. **Scoring.** Severity is scored in the context of the environment. Kai assesses network reachability, vulnerability chaining, and real-world exploitability so that the issues that matter surface first.

6. **Routing.** Each validated exposure gets a remediation plan sent to the responsible owner. Ticketing and verification are built into the pipeline.

Kai's co-founder and CTO, Damiano Bolzoni, summarized the design choice this way: "We implemented Claude, and LLMs in general, as a fully autonomous system rather than as a chatbot." He said the approach "allowed us to use LLMs in sensitive and complex workflows while keeping control, auditability, and reliability."